`BetaManagedAgentsSessionAsyncToolsParams` is imported from `anthropic::types::beta::sessions` in the Anthropic Rust SDK. Its `enabled()` function produces the value that `.async_tools(...)` takes on `SessionCreateParams`, which enables async tools for the Claude Managed Agents (beta) session being created. The call is chained after `.build()`, once the agent and environment IDs are set.

```rust
use anthropic::types::beta::sessions::{
    BetaManagedAgentsSessionAsyncToolsParams, SessionCreateParams,
};

let params = SessionCreateParams::builder()
    .agent(&agent_id)
    .environment_id(&environment_id)
    .build()
    .async_tools(BetaManagedAgentsSessionAsyncToolsParams::enabled());
```